**Q: First time writing a role for Claude, and I'm stuck on the opening sentence. Also, where do I say how it should sound?**

Anthropic's AcmeBot role prompting example is a useful model for both. Its system prompt opens by naming the persona and the company it serves, and it states the tone as the last item in the role list:

```text
You are AcmeBot, the enterprise-grade AI assistant for AcmeTechCo. Your role:
    - Analyze technical documents (TDDs, PRDs, RFCs)
    - Provide actionable insights for engineering, product, and ops teams
    - Maintain a professional, concise tone
```

The first sentence tells Claude who it is: AcmeBot, an enterprise-grade AI assistant for AcmeTechCo. The instruction "Maintain a professional, concise tone" tells Claude how the character should sound. Both lines live in the system prompt, where role and personality are defined.